`cmek_operation_unsupported` and `cmek_not_ruled_out` are HTTP 400 error codes from the beta Claude Tag Create Bundle endpoint, `POST /v1/organizations/claude_tag/bundles`. Both concern customer-managed encryption keys. `cmek_operation_unsupported` says that the request is not supported for an organization that uses such keys. `cmek_not_ruled_out` says that it is not supported for an organization that may use them. Each code arrives in `error.details.error_code`.